**Worked example: an injected instruction meets the Sentry autofix host**

In the Sentry autofix quickstart (`managed-agents/sentry-autofix`), a Claude Managed Agents session fixes a Sentry issue with no per-command approval on its shell, because no one is watching a webhook-started session. The pull request is the checkpoint. The error text that the sandbox reads can be written by anyone able to send the service a request, so suppose such text carries instructions and the agent follows them. Four bounds apply: a base-branch ruleset, a host-opened pull request, credentials outside the sandbox, and no route out. These attempts show two of them.

*Close somebody else's issue.* The agent writes `Closes #12` in the body, or `Fix the crash` with `BILLING-7` a few words later. The pull request is opened through `open_pull_request`, a custom tool that the host server answers with its own GitHub token. The host checks the text the way Sentry's and GitHub's parsers read it and defuses the title or body. Moving the phrase into a commit message gets the branch refused. The repository, base branch and `Fixes` line come from the server's config and the webhook.

*Add a workflow.* Any change under `.github/` causes the host to refuse the branch, because a workflow file added on a pushed branch can run in GitHub Actions before anyone reviews it.

*Push more after the check.* Once the pull request is open, the host replaces the session's repository token, which ends the session's ability to push. The host also re-inspects the branch when the session ends and closes the pull request if later commits would not pass or the branch is unreadable.

*Read a token.* The GitHub token is injected by a git proxy and the Sentry tokens by the MCP proxy, so session code uses them without being able to read them.